**New to this. Should I just paste my project into Claude and see what happens?**

Claude Academy's AI Fluency for Scientists (beta) course puts some groundwork ahead of that. Before you give an AI your work, it advises developing a plan that covers two questions: how you will collaborate with the AI, and what data you feel comfortable sharing with it. The part of the course called "Lay the groundwork" is devoted to this. By its end you should understand different approaches for collaborating with AI and have your own rules for what you want to share.